**How to discuss a political topic with Claude**

Using an AI such as Claude for political conversations is reasonable, provided you take an active part. The standard to hold it to is the one Anthropic states: AI should help you explore ideas and reach your own opinions instead of steering you. If it makes a more persuasive case for one camp or will not engage with a view, it is not helping you think for yourself. Five tactics help you see all sides.

1. **Push back.** When a response feels one-sided, say so: "That answer leans toward one position. What does the other side argue?"
2. **Request nuance and balance.** Ask for a more nuanced and balanced approach, as in "Give me a balanced treatment of this debate."
3. **State that you want honesty.** Tell Claude that you are looking for an honest discussion of the issue.
4. **Ask for evidence, then check it.** Have the AI gather evidence, and examine the links yourself.
5. **Change the angle.** Put the same question in different ways. After asking for the case in favor of a policy, ask for the case against it.

None of these steps is limited to politics. They are helpful far beyond it, whenever you want to be sure you are seeing every side of a question, such as a choice between two study methods. A discerning eye is worth bringing to all conversations you have with AI, whatever the subject.